The instructions behind a language-tutoring chatbot were tuned over months against an older Sonnet model. After pointing the bot at Claude Sonnet 5.6, its developer wonders which of those instructions need rewriting, and she has started altering sentences at random to see what happens.

A dedicated guide on Claude Platform fits this problem. "Prompting Claude Sonnet 5.6" covers what to change in prompts for that particular model:

```text
https://platform.claude.com/docs/en/build-with-claude/prompt-engineering/prompting-claude-sonnet-5-6
```

She can read it alongside the tutor's system prompt, the standing instructions given to the model, and use it to decide her edits. Reviewing prompts is on the Claude Sonnet 5.6 migration checklist for every starting model. If her bot is moving from Claude Sonnet 5.5 or Claude Haiku 5.5, she should apply any system prompt change in new conversations. She should also test in a development environment before switching production traffic.